**My spreadsheet has one column, mean app tokens per case. A second model grades the outputs of our Claude app. Anything missing?**

Two things. The grading model, usually called the judge, consumes tokens too, so in a model-graded eval the count for a case has four parts: app input, app output, judge input and judge output. The other gap is spread. A mean alone doesn't show how far cases differ, so report `min / median / max` tokens per case. All of these numbers should be measured, taken from the `usage` recorded on the rows of your pilot run (the small trial before the full pass). If the eval has no model judge, the app's input and output make up the count.